**Claude Code and the Enterprise IP allowlist**

In Claude Code, a block from the Claude Enterprise IP allowlist shows up as a 403 API error with this message:

```text
Your IP address isn't in this organization's allowed range.
```

The allowlist is a beta feature that limits an organization's covered apps to specific IP ranges, and it applies to Claude Code when the user signs in with a Claude account.